Someone who has run the Claude Agent SDK's Resume Generator demo with `npm start "Person Name"` will next want to open the finished resume. This demo from the anthropics/claude-agent-sdk-demos repository writes it as a Word file named `resume.docx` inside the `agent/custom_scripts` directory. The complete path to look for is `agent/custom_scripts/resume.docx`.